**Generative AI: current capabilities**

Generative AI, meaning AI that creates new text, images or code, has several current capabilities that Claude Academy's AI Fluency for K-12 Educators course highlights. They include versatility across tasks, conversational awareness, and the ability to connect with external tools. The course presents these strengths in its lesson "AI capabilities and limitations," alongside a matching list of the areas where the technology currently falls short.